A product manager returns from three days off, opens the on-call channel, and wants the latest status message to describe the situation as it is now. In the fictional `weather-week.md` example of Anthropic's anthropics/oncall-kit repository, the weather routine, which reports checkout health as a mood, posts for reasons beyond mood changes.

It posts when an incident opens: on Tuesday at 15:10, minutes after INC-371 for card declines is declared, the trigger is "incident opened". It posts when the incident ends: on Thursday at 16:40 the trigger is "INC-371 resolved (still partly_cloudy: checkout p95 backlog draining)". It also posts on a "4h check-in" trigger, as on Friday at 09:00, when the last post would mislead a fresh reader because the dominant cause has changed. That last case serves someone like the product manager, who reads the channel without the week's context.